`attribute.org` = `assertion.tenant` is an optional attribute mapping on the Google Cloud provider for Claude Tag. It lets you grant IAM roles to all of your organization's agents (Claude's per-channel Slack identities) as one principal set. The identity token's `tenant` claim carries the same organization ID as its subject, so this condition is the subject prefix check in claim form:

```text
attribute.org == "<your organization ID>"
```

Like the prefix check, it admits every agent in the organization.